Claude for PowerPoint, the Claude add-in for Pro, Max, Team, and Enterprise plans, runs on three kinds of PowerPoint:

- PowerPoint on the web.
- PowerPoint on Windows with a Microsoft 365 subscription, at build 16.0.13127.20296 or later.
- PowerPoint on Mac, version 16.46 or later.

The Mac option carries one more condition: the computer also needs macOS 13.3 or later.